In a pull request for a museum's audio-guide assistant, a developer tries to make Claude's exhibit lookups obey their schema and writes the switch inside `input_schema`, beside `properties`. The reviewer asks whether it belongs there.

It belongs one level up. Strict tool use on the Claude API, which makes tool inputs follow the tool's JSON Schema, is turned on by `"strict": true` as a top-level property of the tool definition, alongside `name`, `description` and `input_schema`:

```json
{
  "name": "get_exhibit",
  "description": "Look up an exhibit by title",
  "strict": true,
  "input_schema": {
    "type": "object",
    "properties": {"title": {"type": "string"}},
    "required": ["title"],
    "additionalProperties": false
  }
}
```

In the Python SDK the value is written `True`. On a supported model such as `claude-opus-5-6`, a response whose stop reason is `tool_use` then carries an `input` that follows this schema and a valid tool `name`.